A developer is building a dashboard for a logistics company where an agent reconciles shipping manifests. She wants the screen to update as the agent works, without refreshing on a timer. Claude Managed Agents, reached through the `client.beta` namespace of the TypeScript SDK (`@anthropic-ai/sdk`), streams a session's events over SSE (server-sent events). She opens the stream with the session's ID, reads it with `for await`, and switches on `event.type` to decide what each event means for her interface:

```typescript
const stream = await client.beta.sessions.events.stream(session.id);

for await (const event of stream) {
  switch (event.type) {
    case "agent.message":
      // the agent's output
      break;
    case "session.status_idle":
      // the session went idle
      break;
  }
}
```

Other event types on the same stream include `agent.tool_use`, `agent.mcp_tool_use`, `agent.custom_tool_use` and `session.status_terminated`.